A program that pauses to read from stdin has something in common with the editor `vim`, the pager `less` and a password prompt: each needs input while it runs. None of them can be used in the shell session behind the Claude API's bash tool, which Claude uses to request commands from an application. The restriction covers every command that waits for stdin input, and the named programs are only examples.